Aiko maintains a Claude Code plugin that her organization deploys to all staff. It logs lines, reads and sets environment variables, and runs some WebAssembly. She asks whether an employee's own plugin could intercept any of that.

With Claude Code's built-in sec-default mod in place, it cannot. An organization's plugins sit in the `prepend` or `append` tier, above and below the user tier where personally installed plugins run. For plugins in those two tiers, sec-default sends four events past the user tier:

- `ui.log`: no user hook rewrites or drops the line.
- `env.get`: no user hook answers the read.
- `env.set`: no user hook rewrites or drops the write.
- `wasm.compile`: no user hook reads or replaces the WebAssembly.

The same events from other callers pass as usual, except `env.set` on pinned variables, which sec-default refuses to user-tier callers.